Without opening a public endpoint or letting a key into the sandbox, you can still give a Claude Managed Agents (beta) agent the result of an authenticated API call. The whole exchange takes place on the authenticated event stream. Your orchestrator, which has the key, executes the call once the agent's request is allowed, then sends the output back on that stream. This is the custom-tool pattern: the request is an `agent.custom_tool_use` event and the answer is a `user.custom_tool_result` event.